A wedding photographer's scheduling assistant sends raw HTTP requests to `claude-opus-5-6` with a `get_weather` tool defined. Its code prints only the text of each reply, so the developer sees a friendly sentence and cannot find which city Claude wants looked up.

The city is in a different part of the reply. In the Claude Messages API, a tool call arrives as a `tool_use` content block with four fields: `type`, `id`, `name` and `input`. One assistant turn can hold a text block as well as the call:

```json
[
  {"type": "text", "text": "Let me check the weather."},
  {"type": "tool_use", "id": "toolu_abc123", "name": "get_weather", "input": {"location": "Paris"}}
]
```

`name` tells the scheduler which function to run, and `input` supplies the arguments, here the location Paris. The code should also keep `id`, because the result it sends back refers to that value. Code that filters the content array to text blocks alone drops the call.